Joining a Claude Enterprise organization happens through single sign-on, where the organization has configured it, or by accepting an emailed invitation. That email goes out when an invite is created with the Admin API. While the recipient has not yet acted, the invite's status is `pending`, and acceptance turns it to `accepted`. An invite left alone for too long becomes `expired` once the time that the server assigned to it goes by. That time is held in `expires_at`.